**Breezy HR MCP: connecting Claude to a hiring workflow**

Breezy HR MCP is a plugin listed on the Claude marketplace. It connects Claude to Breezy so that a person can manage a hiring workflow from within a conversation. The listing describes the span of that workflow as running "from job creation to reporting on hiring activity," and it opens with the line "Turn a conversation with Claude into actual work."

The component that makes the connection is the Breezy MCP server. It links Claude directly to the user's own Breezy Hire instance. Two kinds of data are central to the link: position data and candidate data. Through Claude, the user can both view this data and interact with it.

Natural language is the means of control. A user states a task in ordinary words, and the range of tasks that the integration supports is wide. At one end is the viewing of candidate and position data. Further along are emailing candidates and analyzing hiring pipelines and workflows. The tasks therefore cover looking things up, communicating with candidates and studying how hiring is proceeding.

The marketplace listing also makes a claim about the effect of working this way. In its words, "This conversational approach streamlines and simplifies recruiting functions across your hiring team." That statement is the listing's own description of the benefit, and it is framed around the hiring team as a whole.